**Q: Does Eddie AI have tools for multi-camera shoots, and is there anything for working with the transcript?**

It lists two tools for each. For multicam footage, where several cameras film the same scene, the Eddie AI plugin's Claude marketplace listing includes `create_multicam_group` and `assign_media_to_multicam_group`. For transcripts, it includes `find_transcript_segments` and `correct_transcript`. Both pairs match claims elsewhere in the listing: Eddie AI says that multicam footage is synced, and that Claude reads the transcripts and checks the shots while Eddie builds the edit. One of the listing's example requests to Claude is "Find every answer about pricing."